Orders from a print shop's agent started bouncing right after the developer hardened its stored key. The print-queue service answers every call with a rejection, and it turns out the service reads its key from a field inside the posted data.

The cause is `injection_location`, the setting on a Claude Managed Agents (beta) vault credential that says where the real secret replaces the sandbox's placeholder. The recommended value is:

```json
{"header": true, "body": false}
```

With it, a service that looks in the body receives the placeholder and refuses the request, so confirm that the service reads the key from a header before applying this value. Write both fields out each time. A create request with no such object enables header and body together, and an update alters only the fields it sends. The setting belongs to environment variable credentials, which self-hosted sandboxes do not offer.